The `fraud-detection` skill in anthropics/healthcare checks Medicare and Medicaid claims against what it calls the public rulebook: NCCI MUE, OIG LEIE, CMS enrollment and PFS. It orchestrates a three-tier investigation. A deterministic floor performs the detection, and the model works on top of that floor, judging findings and writing the narrative. Every allegation involving a dollar amount or a rule traces back to the deterministic floor rather than originating with the model.